**Q: Before I build an encrypted token table plus a lookup layer for my Claude agent's integrations, is there anything on the platform that already does this?**

Yes, if you're using Claude Managed Agents (beta, header `managed-agents-2026-04-01`). It provides two authentication primitives, vaults and credentials. You register a credential for a third-party service one time, and from then on you refer to it by ID when you create a session.

That takes three jobs off your list. You don't operate a secret store of your own, you don't send tokens along with every call, and you don't lose track of which end user the agent was acting for. A vault is the set of credentials belonging to one end user, so each of your users maps to a vault.